Joining a team mid-project, Aiko inherits a Python service in which Claude on Amazon Bedrock answers hotel guests' questions by calling custom functions. She sees several unfamiliar pieces of code and wants to know which one comes into play when.

The service is built on tool use, a flow between her server and Claude, and its code pieces come in this order:

1. **JSON schema**: the description of the function that is included when calling Claude.
2. **ToolUse part**: Claude's request to run the tool.
3. **Tool function**: the plain Python function that gets executed in response.
4. **ToolResult part**: the results provided back to Claude.

Claude then uses those results to formulate its response to the guest. When Aiko traces a conversation through the service, she can follow it from schema to ToolUse part, then to the function, and finally to the ToolResult part.